**Guided demo (Part 1) and stage 0**

The guided demo is Part 1 of the Agent SDK Workshop, the `anthropics/agent-sdk-workshop` materials for the Claude Agent SDK for Python. It runs one agent on one task four times, in stages numbered 0 to 3. Between runs, the participant flips one switch in `config.py` and watches the agent get better at the same job. At stage 0, all toggles are off and the only SDK primitive in use is `system_prompt`, so the agent just chats, with no tools and no state.